The iMessage channel for Claude Code decides who may reach the session differently from the Telegram and Discord channels, which bootstrap their sender allowlists by pairing. At startup it detects the user's own addresses from the Messages database and lets those through automatically. Other senders are added by handle. The iMessage channel is part of the channels research preview, and Team and Enterprise organizations must explicitly enable channels.